# Overheard: does the location decide where Claude runs?

Two engineers were reading a request URL for Claude Models on Google Cloud (Anthropic managed), which contains the segment `locations/global`.

**Ines:** If that segment says `global`, I suppose a different value there would keep inference in the US.

**Tomek:** It wouldn't. On this offering the location and the place where inference runs are separate things. US-only inference has its own parameter: you set `inference_geo: "us"`.

**Ines:** Once, as an environment variable?

**Tomek:** On each request that should be US-only. The location stays at `global` while you do it.

**Ines:** But the location can be changed. I've seen `ANTHROPIC_GOOGLE_CLOUD_LOCATION`.

**Tomek:** That variable sets it, and the `ant` CLI has the flag `--google-cloud-location`. Leave it unset and you get `global`, the value you're supposed to keep anyway.

**Ines:** Does setting it have any other effect?

**Tomek:** For the CLI, yes. It uses Claude Models on Google Cloud (Anthropic managed) once the project, the workspace ID or the location is set. The flags are `--google-cloud-project`, `--google-cloud-workspace-id` and `--google-cloud-location`, and any one of the three settings is enough.

**Ines:** My shell already exports `GOOGLE_CLOUD_PROJECT`. That's a project.

**Tomek:** That variable doesn't trigger the switch. Nor does the base URL from `--google-cloud-base-url`, and combining the two still isn't enough. These two exports are picked up by both the CLI and the SDK client:

```bash
export ANTHROPIC_GOOGLE_CLOUD_PROJECT="my-project-id"
export ANTHROPIC_GOOGLE_CLOUD_WORKSPACE_ID="wrkspc_01AbCdEf23GhIj"
```

**Ines:** Any version caveat?

**Tomek:** Update `ant` to the latest version. A version without support for this offering ignores the `ANTHROPIC_GOOGLE_CLOUD_*` variables.